**Q: We registered Claude Desktop as a Web app in our identity provider for gateway single sign-on. Can I just flip it to the right type, and which type is that?**

For Claude Desktop on third-party (3P) signing in to an LLM gateway, the application should be a public/native client. Okta calls this **Native Application**. In Entra ID, use the **Mobile and desktop applications** platform.

Flipping it probably won't be possible. Application type generally can't be changed after creation, so you may need to create a new application with the correct type. A Web registration is a confidential client that expects a client secret, which Claude Desktop, as a public PKCE client, doesn't send; the usual result is `Token exchange failed (HTTP 401)`. If your provider is Google Workspace, check the single sign-on prerequisites.